Data models and business logic change constantly, which can leave an analytics agent working from stale definitions. At Anthropic, a modeling change that would break a downstream dashboard or invalidate a documented metric is flagged by CI, and the repair goes into that same PR. This works because nearly all data code, including modeling, semantic layer, reference docs and canonical dashboard definitions, sits in one repo with cross-layer integrity checks. Anthropic's data team, writing on June 3, 2026 in "How Anthropic enables self-service data analytics with Claude," calls this main defense colocation.